A roofing contractor has two different weather questions. On Sunday night he schedules crews for the coming days, and each morning he wants a fast read on the day ahead and how it compares with the day before.

The Tomorrow.io Weather MCP App for Claude has a widget for each. Weather Forecast shows current conditions plus a 6-day outlook for any location, which suits the Sunday scheduling. Weather Summary is a quick snapshot that includes a 24-hour forecast written in natural language and a today-vs-yesterday comparison, which suits the morning check. The two differ mainly in time span: six days ahead for Weather Forecast, the next 24 hours for Weather Summary. The app's marketplace listing says he simply asks in the conversation and Claude renders the right widget automatically.